**Q: Before picking a language for our self-hosted Managed Agents worker: which SDKs handle memory stores for us?**

Python, TypeScript, and Go. On August 19, 2026, Claude Managed Agents sessions running in a self-hosted sandbox gained the ability to attach memory stores, and the workers in those three SDKs were the ones named as doing the transfer. The work ran in both directions. A worker downloaded each store attached to the session into the sandbox, placing it at that store's `mount_path`. When the agent changed the contents, the worker synced those changes back to the store. If persistent agent memory on your own sandbox matters to the project, choose among those three languages for the worker.